A deployment chatbot shows a status line by printing the text of Claude's latest response. During long builds the line is sometimes blank, although the response does contain a call to `wait`.

The bot uses async tools on the Claude Messages API. The application answers the build call right away with a `tool_result` whose `status` is `"running"`, and Claude calls the declared wait tool when it has nothing else to do or say until a result arrives. The text that Claude writes before a `wait` call doesn't always reach the application as a `text` block.

Display code should therefore not assume that such a block accompanies every `wait` call. The application itself runs the build and tracks the running calls, so it already knows that a build is in progress and can show that in the status line.